Priya manages operations at a logistics firm, and every Monday she loses most of the morning scrolling through chat threads, email chains and shared documents to learn what happened the week before. She wants the important news gathered in one place, in a form she would enjoy reading.

Claude can build her a company newsletter. Once her company tools are connected, Claude reads across the company's channels, identifies what matters to her, and packages it as a publication-style digest, meaning a curated summary laid out like a news publication. To set this up, she enables the Slack connector and the Google Drive and Gmail integrations in Settings > Connectors, then asks Claude for a digest of a specific week. Catching up then takes minutes of curated reading instead of hours spread across channels and platforms.